**One cue fewer on two models**

Developers running Claude Sonnet 5.6 or Claude Opus 5.6 should verify by testing that important details reach memory files before context editing (beta) clears old content. The reason is a missing signal. The Claude API normally warns Claude to save important information when the context nears the clearing threshold, but it skips the warning for these two models. That leaves the other cue, the instruction to save progress as work goes on, which comes from the memory tool.